**When the browser runs on someone else's infrastructure**

If a provider operates the browser, you do not set its outbound network rules or its isolation, and any request your driver fails to intercept has the reach of that provider's network. Uploads change as well, since your upload root directories cannot be mounted there. Two approaches work: validate paths on the side where the browser actually runs, or reject uploads by path and rely on `document_ids`. These are the conditions of using a hosted browser with the Anthropic Python SDK's `browser_toolset_20260801` on `client.beta.messages`.